**The `system` parameter (Claude API, count_tokens)**

`system` is an optional top-level body parameter of `POST /v1/messages/count_tokens`, the Claude API endpoint for counting the tokens in a Message. It holds the system prompt, which is a way of giving Claude context and instructions, such as a particular goal or role. The value is either a string or an array of TextBlockParam. The array form appears here:

```json
{
  "messages": [{"role": "user", "content": "Hello, world"}],
  "model": "claude-opus-5-5",
  "system": [{"type": "text", "text": "Today's date is 2024-06-01."}]
}
```